**The working directory receives session-specific files**

In a self-hosted sandbox for Claude Managed Agents (beta), the working directory is where staged files go. Staged files are the session-specific inputs that a spawn script or `--on-work` handler obtains using the references in the session's `metadata`, for example an S3 path or commit SHA. Timing is part of the rule: staging should be complete before any tool runs. Anthropic doesn't mount files or GitHub repositories into these sandboxes, so the developer's code controls both the placement and the timing.